**Q: My conversation with Claude now has a trail of stale "elapsed time" lines from previous turns. Should I clean those out? Also not sure I'm putting them in the right place.**

Leave them. Each earlier clock should stay exactly as it was sent, because deleting or updating one rewrites earlier content and the cached prefix no longer matches.

For placement on the Claude API, the preferred form is a new message: a mid-conversation system message, where the model accepts one. If your model doesn't accept those, use the in-message form and put the current clock at the end of the newest user message.

Check your model's migration notes as well, since some models read harness text inside or straight after a tool result as a possible prompt injection.